Merge rights and participation in releases of the Model Context Protocol (MCP) project are granted to people who steward an area and carry operational responsibility for it. A candidate must first have spent 6+ months as a Member, and serving that time is no guarantee of moving up. The role carrying these privileges is Maintainer, as defined in SEP-2148, "MCP Contributor Ladder", created on 2026-01-15.